A QA tester is checking a geography bot that connects Claude to Wolfram Alpha, and she wants a sample of what a first reply looks like when a lookup is requested. The Claude Cookbook recipe "Using the Wolfram Alpha LLM API as a tool with Claude" (April 3, 2024), whose Python code sets the model to `claude-haiku-5-5`, prints an example run for this call:

```python
print(chat_with_claude("What are the 5 largest countries in the world by population?"))
```

`chat_with_claude` is the recipe's function that sends the question to Claude. In that run, the initial response had stop reason `tool_use`. Its content held a text block followed by a `tool_use` block, which is Claude's request to run a tool, naming `wolfram_alpha`. The input passed the question word for word:

```json
{
  "search_query": "What are the 5 largest countries in the world by population?"
}
```